Sam's tool for a furniture shop can fail in three ways: the supplier's service it calls goes down, the assistant sends an unacceptable value, or the order breaks a shop rule. He has been inventing a different reporting style for each.

One mechanism in the Model Context Protocol (MCP) covers all three. Under the specification text in MCP proposal SEP-1303 (created 2025-08-05, Final), Tool Execution Errors are reported in tool results with `isError: true` and cover API failures, input validation errors and business logic errors. The proposal's flight example shows the shape:

```typescript
"result": {
  "content": [
    {
      "type": "text",
      "text": "Dates must be in the future. Current date is 08/08/2025"
    }
  ],
  "isError": true
}
```

Sam changes the text for each failure, and the result is forwarded to the model. He should check the current MCP specification too, since SEP-1303 is preserved as a historical record.